Knowing that your model gateway accepts Claude API requests doesn't settle the provider for self-hosted Claude Managed Agents. Ask three more questions. Are its tokens short-lived? Does the credential travel in another header? Does the gateway have its own IDs for models? If every answer is no and one long-lived credential works, the server stays on the default `anthropic` provider. A yes to any of them leads to these two settings:

```yaml
inference:
  provider: gateway
  gateway:
    format: anthropic-messages
```

The `gateway` block also needs `url` and `model_map`.